# Glossary: the vocabulary of a regional Claude call on Amazon Bedrock

These terms describe requests to Claude on Amazon Bedrock's `bedrock-runtime` endpoint, made with cURL or the `ant` CLI.

**Routing prefix.** This is the first segment of the model ID. `global.` requests dynamic routing, and regional prefixes (also labeled CRIS) route traffic through one geography. Changing routing means changing this segment, so `global.anthropic.claude-opus-4-6-v1` turns into `us.anthropic.claude-opus-4-6-v1`. A model accepts only the prefixes that it offers.

**Covered region.** This is an AWS region that belongs to the prefix's geography. `us-west-2` is covered by `us.`, and `ap-southeast-2` is covered by `au.`. The request has to be sent to a covered region.

**Invoke URL.** A raw InvokeModel call places the region in the host name and the model ID in the path.

**Signing scope.** The string given to `--aws-sigv4` names the region a second time, as in `aws:amz:us-west-2:bedrock`.

**Key pair and session token.** SigV4 signing uses the access key ID and secret passed with `-u`. The session token travels separately, in the `x-amz-security-token` header.

**Request body.** It is JSON, declared with `content-type: application/json`, and holds `anthropic_version`, `max_tokens` and `messages`.

```bash
curl https://bedrock-runtime.us-west-2.amazonaws.com/model/us.anthropic.claude-opus-5-6/invoke \
  --aws-sigv4 "aws:amz:us-west-2:bedrock" \
  -u "$AWS_ACCESS_KEY_ID:$AWS_SECRET_ACCESS_KEY" \
  -H "x-amz-security-token: $AWS_SESSION_TOKEN" \
  -H "content-type: application/json" \
  -d '{
    "anthropic_version": "bedrock-2023-05-31",
    "max_tokens": 1024,
    "messages": [{"role": "user", "content": "Hello, world"}]
  }'
```

**`ANTHROPIC_BEDROCK_REGION`.** The `ant` CLI reads its AWS region from this environment variable. The model, token limit and message are flags:

```bash
ANTHROPIC_BEDROCK_REGION=us-west-2 ant messages create \
  --model us.anthropic.claude-opus-5-6 \
  --max-tokens 1024 \
  --message '{role: user, content: "Hello, world"}'
```